**Q: What made Claude Cowork useful to Anthropic's product managers?**

The biggest unlock was plugin stacking, according to Anthropic's guide "How teams at Anthropic use Claude Cowork." Instead of relying on one PM plugin, the team layers four in the same session. The productivity plugin supplies personal context and calendar, and the data plugin supplies live analytics. The sales plugin brings customer insights from calls and tickets. The product plugin provides roadmap methodology and the structure for a PRD (product requirements document).

Before Claude Cowork, the guide says, Claude couldn't help with core PM work such as strategy, roadmaps and PRDs, because it lacked the organizational context to say anything useful.